A retailer's finance department relies on a month-end closing plugin, and the Claude administrator wants it ready for every finance analyst while store managers never come across it. Emailing install instructions to finance staff has been the stopgap.

On Claude Enterprise plans, a user group can have its own availability for a plugin, separate from the organization-wide setting. The administrator can leave the plugin **Not available** for the organization and set the finance group to **Installed by default**, so one team has it and everyone else doesn't see it.

The control is **Group access…** in the menu at the end of the plugin's row, on the **Inventory** tab of **Plugins & skills** or the **Plugins** page in **Organization settings**. This works on Enterprise only. Team plans have no group setting, though a Team Owner can pilot a plugin by sharing it with specific people.